**Q: My debug prints in the re:Invent 2025 coding agent demo never show up in CloudWatch. Why?**

The CLAUDE.md of the archived anthropics/riv2025-long-horizon-coding-agent-demo repository records this pitfall: Python `print()` output is invisible in CloudWatch. OTEL auto-instrumentation, which collects the log output in this setup, captures only what comes from the Python `logging` module.

The advice there is to use `logger.info()` for anything you need to see. An empty CloudWatch log therefore doesn't show that the line with your `print()` call failed to run, because that output would not have been captured either way. Replace those calls with `logger.info()`.